With an hour left before merging, Felix has a list of problems from his bug check and needs to decide which ones block the merge.

Claude Code's `/code-review` uses three severities, from most to least severe. Important marks a bug to fix before merging, because the reviewed change adds it or makes it worse. Pre-existing marks a bug already in the codebase that the change leaves as it was. Nit marks a minor issue worth fixing: code that breaks a `CLAUDE.md` rule, or a bug that harms nobody, such as a misleading log message.

Felix starts with the Important findings. In the terminal, below `max` effort on Fable models and Claude Opus 5.5 or later, the other two kinds are mostly hidden by default. This shows them on v2.1.339 or later:

```text
/code-review --include-nits --include-pre-existing
```